**I'm building an error enum for our integration. What do the four 402 and 403 refusals below mean for a request that we bill to a customer?**

All four come from linked billing, the Claude Platform OAuth (beta) feature that charges a Claude API request to a customer's linked Claude organization.

| Status | Code | Meaning |
| --- | --- | --- |
| `403` | `user_profile_not_billable` | A credential, authentication setting or customer organization problem blocks billing |
| `403` | `linked_billing_required` | Anthropic has limited your organization to billing customers |
| `402` | `linked_organization_spend_limit_reached` | The customer hit a cap or limit, or lacks usable credit |
| `402` | `linked_organization_billing_unavailable` | Anthropic can't bill the organization, or a started reply was cut |

Leave room in the enum, since other codes exist, such as 403 `user_profile_billing_not_authorized`. On `/v1/messages`, read the code from `error.details.error_code`. `/v1/chat/completions` doesn't send it.